**Q: In the openshell-policy demo from anthropics/claude-quickstarts, my second session read example.com without asking for anything, and then the shrink step refused to run. Why?**

Both results are part of the demo's design. After the first session is granted `example.com` and uses it, `agentpolicy promote` prints that grant as a diff of the profile's `policy.yaml`, the starting policy for that kind of agent. The demo script applies the diff, standing in for the person who would read it. The second session therefore starts with that access and makes no proposal at all.

Next, `agentpolicy shrink` shows which starting grants would be removed for disuse. When it has too little evidence for its time window, it refuses, because "missing evidence is not evidence of disuse."